**Does it matter how our own organization pays Anthropic?**

*We're setting up Claude Platform linked billing (beta). Since customers pay for their requests, I assumed our own payment arrangement was irrelevant. Anthropic doesn't bill our organization directly, and we're seeing 403 `permission_error` with no error code.*

Your arrangement does matter, and it's a known cause of that response. When Anthropic doesn't bill your organization directly, it can't bill linked customers on your behalf, and the Claude API returns `403 permission_error` without an error code. The fix is to bill customers from an organization that pays Anthropic directly. The same status and type also appear when a customer's access token is used on an endpoint that doesn't take it, so check that as well.